A recipe-publishing platform has been sending scanned cookbooks to Claude from a Rust service for months. The developer tracks uploads in a hand-kept spreadsheet that has drifted out of date. He wants an admin command that shows what has been uploaded, looks up one file's details, and removes files that are no longer wanted.

The Files API in the Anthropic Rust SDK has a method for each of these jobs. Besides `upload` and `download`, `client.files()` offers three more:

- `list` lists the files.
- `retrieve_metadata` gets the metadata for a file.
- `delete` removes a file.

His admin command can use `list` in place of the spreadsheet, `retrieve_metadata` to inspect a particular cookbook, and `delete` to clear out the ones that are finished with. All of them are reached through `client.files()`, and no beta header is needed.